**Q: I'm new to Claude Managed Agents. Do I have to create a special kind of agent for a subagent, or flag it somehow?**

There's no special kind. A worker, also called a subagent, is an ordinary agent made of a model, a toolset and a system prompt, created with `client.beta.agents.create` under the beta `managed-agents-2026-04-01`. The link is made on the side of the orchestrator, the agent that delegates: it can hand work to the worker because the worker is listed in `subagents.predefined_agents` of its `multiagent` block. In the Python SDK, with `worker` being the agent you already created, the block looks like this (it also disables inline agents and workflow runs so that tasks stay on that worker):

```python
multiagent = {
    "type": "multiagent_20261001",
    "subagents": {
        "type": "enabled",
        "inline_agents": {"type": "disabled"},
        "predefined_agents": [{"type": "agent", "id": worker.id}],
    },
    "workflows": {"type": "disabled"},
}
```